**Do transcripts get cleaned up on their own after a capped session stops? Also, does any of this work on AWS?**

Transcripts stay until you delete them. Claude Managed Agents sessions are stateful resources whether or not they carry a budget, and setting a spend cap doesn't alter that. They are not eligible for ZDR, with one exception: self-hosted Managed Agents under Legacy ZDR.

On platforms, session budgets are available in beta in three places: the Claude API, Claude Platform on AWS, and Claude Models on Google Cloud (Anthropic managed). AWS is therefore covered through Claude Platform on AWS. The beta header is `managed-agents-2026-04-01`.